A `container_upload` block makes a file uploaded with the Files API available to the Anthropic API's code execution tool. It carries the `file_id` and sits in the user message's content next to a text block holding the request. In this Python example, `file_metadata` is the metadata object returned by the upload:

```python
[
    {"type": "text", "text": "Run a detailed analysis to determine major drivers of churn."},
    {"type": "container_upload", "file_id": file_metadata.id},
]
```